**Are connector auth user counts complete now?**

*Our `managed_auth_distinct_user_count` looked low in November. If I backfill the whole month from Get Connector Usage, will it all be corrected?*

Only part of the month. A fix went live on November 23, 2026, for Get Connector Usage in the Claude Enterprise Analytics API, and it applied to data for November 19, 2026 (UTC) and later. Earlier days were not recounted, while counts already pulled for November 19 onward can change.

The bug affected chats reached by the session counting change: `individual_auth_distinct_user_count` and `managed_auth_distinct_user_count` left out users who used a connector. For most organizations, the counts now include most of those users, which is not a promise of all of them. Expect values that can be higher, and numbers where `null` used to appear.